**Loading the interface before the tool call**

Streaming a tool's inputs to an in-chat interface is one feature made possible by loading that interface early. A Model Context Protocol (MCP) host can do so because the location of the interface is given in the tool description, so no call has to happen first. This step of the MCP Apps flow is named UI preloading. The location is a `ui://` resource, and a tool that supports MCP Apps names it in this field of its description:

```
_meta.ui.resourceUri
```